**I was browsing the anthropics/oncall-kit repo and found INC-2034.md. Is that a real outage from Anthropic's CI?**

No, it is made up. The file is a test fixture, one of the fictional incident threads that On-Call Kit keeps under `test-fixtures/corpus/threads/`, and its heading says so: "INC-2034 — 2026-06-30 (FICTIONAL — test fixture)".

The thread imitates an incident channel. At 22:52, alerts-bot reports `runner-capacity` firing, and a responder named Priya Shah takes it. The responder looks at `runner.available` by pool, reads the autoscaler logs, runs the read-only `kubectl get nodes | grep NotReady`, and compares node image and driver versions against the last known good ones. The stated root cause is "autoscaler stuck on cloud API errors." After an autoscaler restart, metrics are back to baseline at +26m and the incident is resolved.